**Q: I'm writing types by hand for Anthropic's beta Workspaces API. What forms can a storage setting take?**

There are three forms: internal storage, external storage and no storage. The beta Workspaces API on the Claude platform expresses them as two union types, `BetaStorageMember` and its `Param` counterpart `BetaStorageMemberParam`:

```
BetaStorageMember = BetaInternalStorage or BetaExternalStorageMember or BetaNoStorage

BetaStorageMemberParam = BetaInternalStorageParam or BetaExternalStorageMemberParam or BetaNoStorageParam
```

Each variant of `BetaStorageMemberParam` carries the name of its `BetaStorageMember` counterpart with `Param` appended. Watch the naming when you copy them, because only the external variant has `Member` in its name.